**Q: Where do Claude Code's Bash sandbox settings go? I see two different settings files mentioned and can't tell which to edit.**

Pick the file by how widely you want the setting to apply. Bash sandboxing restricts where Claude's shell commands can write and which network hosts they can reach, and its settings can go in either of two files:

- `~/.claude/settings.json` applies across your projects.
- `.claude/settings.local.json` applies to one project.

The project file carries a caveat: Claude Code can ignore entries in `.claude/settings.local.json`, such as when managed settings set `allowManagedDomainsOnly` to `true` or `allowUnsandboxedCommands` to `false`. The location of a setting decides its reach, so choose the file before adding the entry.